A volunteer who keeps the website for a community choir has found the Framer plugin in the Claude marketplace and wants to know what she has to do before it can help with the autumn concert page.

According to the plugin's listing, getting started takes three steps. First, she connects her Framer account. Second, she shares a link to the Framer project she wants to work on. Third, she describes what she wants to build or change. For the choir, that last step might be a message such as: "Add a page for the autumn concert with the date, the venue and a short programme." The same three steps apply whether she wants something new built or something existing changed, since the listing covers both.